`NewToolRunner`, under `client.Beta.Messages` in the Go SDK for the Claude API, accepts two arguments and returns a beta tool runner that loops over tool calls. The first is a `[]anthropic.BetaTool` slice. The second is an `anthropic.BetaToolRunnerParams` struct, which holds the request in `BetaMessageNewParams` and the loop bound in `MaxIterations`. Here `getWeather` is a tool defined beforehand.

```go
runner := client.Beta.Messages.NewToolRunner(
	[]anthropic.BetaTool{getWeather},
	anthropic.BetaToolRunnerParams{
		BetaMessageNewParams: anthropic.BetaMessageNewParams{
			Model:     anthropic.ModelClaudeOpus5_6,
			MaxTokens: 1024,
			Messages: []anthropic.BetaMessageParam{
				anthropic.NewBetaUserMessage(anthropic.NewBetaTextBlock(
					"Is it raining in Seattle?",
				)),
			},
		},
		MaxIterations: 10,
	},
)
```